**Can I leave timeout and retry values uncommented and let Claude tune them?**

*I picked numbers fairly arbitrarily for a Python script in my Agent Skill.*

No. If you don't know the right value, Claude can't be expected to determine it. Unexplained settings such as `TIMEOUT = 47` or `RETRIES = 5` are magic numbers, also called "voodoo constants" (Ousterhout's law). Justify and document each configuration parameter in a Skill script:

```python
# HTTP requests typically complete within 30 seconds
# Longer timeout accounts for slow connections
REQUEST_TIMEOUT = 30

# Three retries balances reliability versus speed
# Most intermittent failures resolve by the second retry
MAX_RETRIES = 3
```

The comments answer the questions that 47 and 5 leave open: why this number, and what trade-off it reflects.